A product manager at a logistics firm had heard that Anthropic runs research surveys through Claude, and she wanted her developers to take part through the company's Anthropic API integration. She searched for a way to switch it on and found none.

The tool she had heard about is Anthropic Interviewer, a research survey tool. It runs on Anthropic's consumer products, such as Claude Free, Claude Pro and Claude Max. It is not currently available for Anthropic's commercial products, a group that includes Claude for Work and the Anthropic API. Her team therefore cannot reach it through the API integration, and moving to Claude for Work would not help. The consumer side of Claude is where these research interviews take place.